An engineering manager, Paolo, was asked why November's automated review bill had jumped. He suspected a few huge pull requests that were reviewed again and again, and he had begun tallying them by hand in a spreadsheet.

Code Review's admin settings can export those numbers. Claude Code 2.1.353 (December 18, 2026) added a "Pull request" choice to the cost CSV there. It gives one row for each pull request reviewed in the dates you choose, with its review count and cost.

Paolo's administrator opens Code Review admin settings, chooses the November dates, selects "Pull request" for the cost CSV and sends him the file. Paolo sorts the rows by cost to find the most expensive pull requests, then checks the review count to see which ones were reviewed repeatedly.